**Chargebacks and spending trends for the Claude API**

An organization that bills internal teams for their Claude API spending needs costs that it can attribute and report. It may also want to watch how spending changes from one workspace to another over time, or see a detailed split of cost by service type. These finance and chargeback tasks are handled by the cost analysis side of the Usage & Cost Admin API. One gap to plan for is Priority Tier, whose costs are absent from the cost endpoint because its billing model differs.